**SSH host versions for Claude Desktop v7.37095.0**

Claude Desktop v7.37095.0, released 2026-11-24, bundled Claude Code 2.1.331. It changed two versions that SSH hosts need for Code sessions: Claude Code 2.1.331 and SSH helper version edb2ad3a106edb03d3c0ac4bde42f95ac690d975. Administrators who install Claude Code or the helper on their SSH hosts themselves, or serve them from their own mirror, had to add both new versions before computers updated. Until they did, updated computers might not start SSH sessions on those hosts or reach them.